Before letting Claude create and delete designs on her behalf, a real estate agent wants to know where those actions take place. Will the listing graphics show up among her own templates, or somewhere separate from her account?

Orshot's listing in the Claude marketplace answers this for the Orshot connector: "Every action happens in your own Orshot workspace, isolated to your account via OAuth." OAuth is the authorization method used when she grants the connector access with her Orshot account.

By Orshot's account, then, when Claude builds a template, renders a property image or removes an old design for her, the action occurs in her workspace and is isolated to her account. The link is set up at the start, when she connects Orshot to Claude and authorizes with her Orshot account.